**Plugins in Claude Code**

Claude Code plugins can contain more kinds of component than the MCP servers and skills that a plugin bundle combines. According to Anthropic's September 25, 2026 post "Build plugins for Claude," plugins in Claude Code can also include LSPs, commands, hooks, and agents. The post ties these four additional component types specifically to Claude Code.